**Q: Is there a proper place in a Claude API tool definition for sample calls? I'd like to add some to my own tool and to web search.**

Use `input_examples`, which holds example input objects that show Claude how to call the tool.

Your own tool qualifies, since user-defined tools support it. So do Anthropic-schema client tools, where Anthropic defines the schema and your application handles execution, such as the bash and text editor tools. Three client tools are exceptions: `computer_toolset_20260801`, `browser_toolset_20260801`, and the wait tool.

Web search doesn't qualify. It's a server tool, meaning it runs on Anthropic's infrastructure, and `input_examples` isn't available on any server tool. That also rules out web fetch and code execution.